Checking, changing, or removing a group's setting for an organization-owned plugin does not have to wait for a customer-managed encryption key outage to end. Uploads, archive downloads, and served-version changes return `400` in that situation, but a Claude Enterprise administrator can manage who may use a plugin as on any other day. The Plugins API resource that stays fully usable for reading, setting, and removing these rules is installation settings.